A research librarian worries about made-up answers, and she would also like to see how long, elaborate prompts are assembled for real lines of work. She asks which part of her course deals with those two concerns.

Both appear in the Advanced level of the Bedrock Edition of Anthropic's Prompt Engineering Interactive Tutorial, a course in the anthropics/courses repository on GitHub. The Advanced level includes Chapter 8, Avoiding Hallucinations, and Chapter 9, Building Complex Prompts (Industry Use Cases). They are the last two of the course's 9 chapters, and each has a lesson and a set of exercises.

The tutorial is intended to be worked through in chapter order. The librarian therefore completes the Beginner level (Chapters 1 to 3) and the Intermediate level (Chapters 4 to 7) before she reaches Avoiding Hallucinations in Chapter 8 and Building Complex Prompts in Chapter 9.